**My integration flakes: right after Enterprise Frontier Safeguards approval I assert that all features are on, and sometimes that fails. What am I missing?**

Approval and feature activation aren't always simultaneous. For a customer you marked for Enterprise Frontier Safeguards (EFS), `data_retention_exemption`, `cmek`, `storage`, and `human_review_exemption` usually become `active` within seconds of Anthropic's approval, but it can take a few minutes. Retrieve the user profile again with `GET /v1/user_profiles/{id}` before treating it as a failure.

A second assumption is worth dropping too. A feature can turn `inactive` while `programs.efs.status` (`Programs.Efs.Status` in C# and Go) remains `active`, so read the `status` of the specific feature in `programs.efs.features` instead of inferring it from the overall value.